An onboarding specialist has a new business customer starting tomorrow. He has to create an account for the company, add its people and set up its login, and he worries that an assistant able to change things might delete something or affect the bill without asking.

The WorkOS connector lets Claude take action in a WorkOS workspace as well as read from it. Claude can create and update organizations, manage users and memberships, configure connections, and run other administrative operations, so he can ask for each onboarding step in plain language. His worry is addressed by a confirmation rule: destructive and billing-sensitive actions require explicit confirmation before they run. If a request of his turns out to be one of those, it does not run until it has been explicitly confirmed.